A data analyst long ago set her coding assistant to run any Python command without asking. Now that an automated check reviews its actions, she wants to know whether her old setting overrides the check, or whether it has been erased.

Neither is the case in Claude Code's auto mode, where a classifier screens each tool call. Permission rules still fire before the classifier, with one exception: allow rules broad enough to grant arbitrary code execution, such as this one.

```
python:*
```

Rules like that are set aside while auto mode is on, because they would let commands skip the classifier entirely. Her settings file isn't modified. The moment she switches to another mode, the rule applies again, and her narrower rules keep working in auto mode throughout.